Permissions for `wag` credential setup depend on the workspace where your Claude Managed Agents agents run. You need to be able to create vaults and credentials there. In the Default Workspace, the `developer` organization role allows it; elsewhere, the Workspace Developer role does. Authenticate through CLI sign-in, Workload Identity Federation, or a Developer API key, since Admin API keys aren't supported. A `wag` credential configures workload authorization grants, the by-request Claude API beta in which an agent calls an MCP server as itself.